# Scoping Filters in the Common Room Watchlist Skill, Compared

In Step 1 of the Common Room watchlist skill, Claude is told to check commonroom_get_catalog for the fields a workspace has, never to guess them, and to run one commonroom_list_objects query per kind of change across the whole watchlist. One query per account is ruled out, apart from detail lookups for the top accounts. The scope therefore depends on choosing the right filter, and a segment in `Me.segments` may hold either contacts or organizations.

| Filter | What it scopes |
|---|---|
| `groupSegmentId` | Account queries; also contacts at those accounts, when placed in an Organization group (`target` "Organization") nested in the Contact filter |
| `memberSegmentId` | Only a segment that holds contacts, such as a champion list |
| `companyWebsite` | A watchlist given as domains |
| `memberLabelId` | The tag that marks the champion set |

An empty result calls for a look at the segment's `entityCount` before reporting no changes.

**Engagement queries follow the accounts.** Visits to pricing, docs, security or integrations pages come from Organizations with `groupWebVisitLastSeen` in the window, filtered by `groupWebVisitPagesViewed`. Newly engaging contacts at watchlist accounts come from `memberLastActivity` or `memberWebVisitLastSeen`, with `recentActivities` requested for dated activity. Because neither result includes a visit date, a web visit is reported as happening "in the window".

**The job-change query follows the people.** It is never scoped by the watched accounts, since someone who left no longer matches the old company. It uses the champion tag, or a contact segment that isn't defined by current company, with `memberJobChangedAt` in the last 90 days. It must request `currentCompany`, `previousCompany` and `jobChangeDate`, none of which is returned by default. If no champion set exists, departures can't be found, and the skill says so.